Personal keys, service account keys and legacy workspace keys are types of Developer API key for the Claude API, and one choice at creation selects among them. For a personal key, pick your name with **(you)** beside it. For a service account key, an organization admin picks a service account. For a legacy workspace key, discouraged for new integrations, the option is **Not linked**. All three options sit under **Linked account** in the Claude Console.